**Can Claude see trust balances and invoices in MyCase, or only case files?**

It can see the billing side too. With the 8am MyCase plugin, which connects MyCase legal practice management software to Claude, attorneys and staff can ask Claude to review time entries, invoices and trust balances. The plugin reaches beyond billing as well: Claude can read messages from the MyCase client portal and review leads. Reviewing these figures is different from handling money, because payments can't be recorded or moved through Claude and must be handled in MyCase. What Claude can show is limited to what the signed-in user's MyCase permissions allow.